**Keeping Instacart out of a single chat**

Gabriel is a culinary student drafting a dinner menu for a class assignment. He has no intention of shopping for it, yet he has Instacart linked to Claude, and talk of dinner can lead Claude to start building a cart. He still wants the app for his real groceries later in the week, so removing it altogether seems excessive.

Claude lets him disable a connected app, an outside app he has linked, for one conversation. In the chat, Gabriel clicks the "+" in the lower left, hovers over Connectors, and toggles Instacart off. Claude won't use it for that conversation. This differs from disconnecting the app entirely, which is done under Customize > Connectors and ends Claude's access to it immediately.